**Refreshing App Attest tokens for Claude**

*I've built OAuth-style clients before, so I assume I need a refresh timer for the App Attest token. Where do I hook that in?*

Nowhere, because the package does it. With `auth: .appAttest(clientID:)` in Claude for Foundation Models, the beta Swift package for Apple's Foundation Models framework on OS 27, both attestation and token renewal are automatic.

The first time the app uses Claude on a device, the package asks Anthropic for a challenge, attests the device with Apple's `DCAppAttestService`, and trades the verified attestation for an access token. Tokens expire after 1 hour, and the package requests new ones as they do. You supply the client ID from your Claude Console app integration and run on a physical device, because App Attest doesn't work in the Simulator.